**Q: What's the safe order for retiring `sessionRetentionHold` in Claude Desktop without losing the sessions it kept?**

The key was deprecated in Claude Desktop v4.16336.0 (2026-11-03), and that release and later ignore it from 12:00 PM PT on December 17, 2026, when retention periods permanently delete the idle sessions it kept. Work in this order:

1. Set all three retention periods to 3650 days in the configuration that sets them. If you use a configuration server or the Enterprise Admin Console, make the change there and not in the device profile.
2. Make the same change in every per-group policy that sets one of the periods.
3. Wait until devices have received the new periods.
4. Remove `sessionRetentionHold`.

A device profile rebuilt from the new policy templates drops the key, so set the periods before any rebuild.